**Can my script manage attachments for our on-call channel?**

*We use Claude Tag's on-call setup. My automation attaches and detaches Bundles everywhere else, and I'd like to include on-call too.*

Leave it out of the script, because the Claude Tag API has two restrictions here. First, the Bundle that belongs to an on-call setup can't be attached or detached through the API. Second, where an on-call setup manages a Slack channel or workspace, the API can't change the attachments in that place.

A Bundle is a named set of access, such as connectors and repositories, that Claude uses once it's attached to a channel or workspace. The Claude Tag API is a beta available only to Claude Enterprise organizations.